**Decision guide: can the Claude Tag API answer this audit question alone?**

The Claude Tag API (beta, for Claude Enterprise organizations only) reads Claude's Slack settings and lists where Claude Tag Bundles are attached. Bundles are named sets of access such as connectors and repositories. The API doesn't deliver a full audit by itself: some attachments, Bundles, channels and Enterprise Grid workspaces fall outside its lists, and shared channels can behave differently from what it returns. Use these cases to decide how far to trust a result.

**"Is this Bundle attached to a channel or workspace?"** List the Bundle's targets, which show exactly those two kinds of attachment.

**"Is this Bundle attached anywhere else?"** Go to claude.ai. The API's targets say nothing about other attachments. Check claude.ai as well for Grid workspaces that aren't set up.

**"Which channels exist in this workspace?"** The channel lists can't settle this, since they include only channels that are set up.

**"What applies in a channel that isn't listed?"** Read its workspace with `include_inherited` set to `true`. An unlisted channel holds no settings of its own and follows the workspace.

**"Is Claude off in this channel shared across Grid workspaces?"** One workspace's result is not enough. Claude may be on because the same channel has it turned on under another workspace.

An audit needs only the `read:claude_tag` scope on the Enterprise Admin API key. Plan the claude.ai checks as a step of their own, after the API calls and before flagging policy violations.